**We're moving an app from the Messages API to Claude Managed Agents. Will our MCP server lose its link to Claude's traces after the switch?**

It won't. The Claude API passes trace context to MCP servers connected through either connector: the Messages API's MCP connector or the Managed Agents MCP connector. In both cases, your server reads the W3C `traceparent` from `params._meta` of requests such as `tools/call` and places its own spans under it.

The sending conditions are also the same for both. The API includes the `traceparent` when your request has a `traceparent` header, or when a destination, meaning the OTLP endpoint you added to receive Claude API spans, receives the request's spans.